**Permission mode on resume in Claude Code**

The permission mode of a resumed Claude Code session, such as `plan`, `auto`, Manual or `bypassPermissions`, depends on the path you use to resume. There are five paths, each with its own rules: the terminal without `-p`, a non-interactive run with `claude -p --resume` or `claude -p --continue`, the VS Code extension's chat panel, the session picker at launch, and `/resume` inside a session.

Those rules take effect only when Claude Code loads the conversation from its saved transcript. A background session that is still running keeps the permission mode it is in when you open it.